**By the numbers: "How three YC startups built their companies with Claude Code"**

Several figures anchor Anthropic's November 17, 2025 article on Y Combinator (YC) startups that use Claude Code, its agentic coding tool. Each is listed with whose claim it is.

**Over 5,000 companies and over $800B.** The article gave these as the number of companies that the accelerator Y Combinator had launched since 2005 and their combined valuation. Stripe, DoorDash and Airbnb are among them.

**50 to 100 accounts.** This is the load that account managers routinely juggle at once, the article said, at hypergrowth startups and established enterprises alike. Jack Stettner and Sam Brickman founded Ambral (YC W25), an AI-powered account management startup, because founder-level customer intimacy becomes impossible to sustain as a B2B company scales.

**1/50th versus one-to-one.** Stettner framed the gap in two remarks. "You can't give an effective account management experience with 1/50th of someone's attention," he said, and he described Ambral's aim this way: "We're trying to provide the experience of every customer having a one-to-one account manager."

**7 hours for 1-2 weeks of work.** Dexter Horthy of HumanLayer recalled this result from a full day of pairing with Vaibhav from BoundaryML (YC W23), who had been skeptical at the start. Horthy named the session as the moment that told him HumanLayer needed to go all in on its Claude Code workflow.